**Forum thread: "When do I write `new`, and when do I call a static method?"**

**Original post.** I'm adding Amazon Bedrock and Microsoft Foundry support to an app that uses the Anthropic PHP SDK. Some snippets instantiate the client with `new`, and others call a method on the class. Is there a rule?

**Top reply.** It depends on the class, and the six platform clients split evenly.

Created with `new` plus named arguments:
- `Anthropic\Bedrock\MantleClient`
- `Anthropic\Aws\Client` (beta)
- `Anthropic\GoogleCloud\Client` (beta)

Created with a static constructor, a class method that returns the client:
- `Anthropic\Vertex\Client`
- `Anthropic\Bedrock\Client`
- `Anthropic\Foundry\Client`

Foundry is in the second list, so you call `Anthropic\Foundry\Client::withCredentials()`.

**Original poster.** Thanks. Bedrock shows up in both lists, though. Which one is mine?

**Top reply.** Check which Bedrock integration you're targeting. If your calls go to the `InvokeModel` API, you're on `bedrock-runtime`, and the class is `Anthropic\Bedrock\Client`. It gives you a choice between `::fromEnvironment()` and `::withCredentials()`. If you're on `bedrock-mantle`, use `MantleClient` and hand it the AWS region by name:

```php
$client = new Anthropic\Bedrock\MantleClient(awsRegion: $region);
```

With PHP named arguments the spelling is part of the call, so write `awsRegion` exactly.

**Original poster.** We use `InvokeModel`. So both of my clients are static-constructor ones, and both have `::withCredentials()`.

**Top reply.** Correct: `Anthropic\Bedrock\Client` and `Anthropic\Foundry\Client` each offer a method by that name.